**The Grants or Programs page in the Claude Console**

The Grants or Programs page (https://platform.claude.com/settings/grants) holds the **Open Verification Portal** button, which leads to the portal where an admin accepts the Platform Zero Data Retention terms. Two cloud offerings use this route. On Claude Platform on AWS, sign in to the Claude Console from AWS with the **Admin** role. On Claude Models on Google Cloud (Anthropic managed), open the Claude Console from Google Cloud.